**`MCPServer("hello-server")`: the sample for MCP tunnel tests**

`MCPServer("hello-server")` is the core of `hello_server.py`, a minimal Python server for testing MCP tunnels on Claude Platform (research preview) when no MCP server is available. It exposes one tool, `hello`, over streamable HTTP on port 9000:

```python
from mcp.server import MCPServer

mcp = MCPServer("hello-server")


@mcp.tool()
def hello(name: str = "world") -> str:
    """Say hello to someone."""
    return f"Hello, {name}!"


if __name__ == "__main__":
    mcp.run(transport="streamable-http", host="0.0.0.0", port=9000, stateless_http=True)
```

In the compose file it runs as the `hello-mcp` service on the `python:3.13-slim` image.